Fork subagents, requested with `subagent_type: "fork"`, were turned on by default in more places with Claude Code 2.1.302. They were already on by default in the terminal, and the release extended that default to `claude -p`, the Agent SDK, the desktop app and VS Code. One surface is excluded entirely: `claude mcp serve` never offers them. To turn them off, set this environment variable:

```
CLAUDE_CODE_FORK_SUBAGENT=0
```